**`/doctor` and `claude doctor` for update problems**

`/doctor` and `claude doctor` both gained a role in diagnosing updates in Claude Code 2.1.153 (May 28, 2026). When an npm global install could not auto-update, Claude Code showed a one-time notice, and `/doctor` listed the fixes. Separately, `claude doctor` began showing the result of the last update attempt.